Growth of 90% week over week, with rapid global adoption, is what Anthropic's enterprise page reported for one large insurer's company-wide deployment. The EMEA company, a Claude Platform customer, called its partnership with Anthropic a decisive step to address critical AI challenges in insurance. It also said that Anthropic's focus on safety and transparency complements its own dedication to customer excellence and stakeholder trust. The insurer is Allianz.